In-house corporate lawyers may handle M&A deals, serve as board and corporate secretary, oversee public company governance, or manage legal entities, and many roles cover only some of these. Anthropic's claude-for-legal GitHub repository has a plugin that treats each of those four practice areas as a separate module and lets the user turn on just the ones that match their job. It is the Corporate Counsel Plugin, identified as `corporate-legal`.